Every Claude model can receive search result content blocks. These blocks, typed `search_result`, carry your text with a source and a title so that Claude can cite it the way it cites web search results. Because availability isn't tied to a particular model, a developer can send them to `claude-haiku-4-5-20251001`, `claude-sonnet-5-6`, `claude-opus-5-6` or `claude-fable-5-2` alike, and has no need to select a model just to get the feature.